**Is there a separate approvals endpoint in the Anthropic Python SDK?**

*Q:* My end customers apply to Anthropic for zero data retention (ZDR). I assumed I'd need some dedicated approvals call to see the outcome. What do I call?

*A:* The outcome lives on the end customer's user profile, so you retrieve that profile by its ID and look at `programs`. In Python:

```python
client = anthropic.Anthropic()

profile = client.user_profiles.retrieve(profile_id)

print(profile.programs)
```

`profile.programs` holds the program statuses, including the data retention exemption, whose status is `active` for an approved end customer. Use the retrieve call rather than the list call, which doesn't return the status, and don't send a beta whose name starts with `user-profiles-`, because some of them omit it.